"Add to memory" is the button that submits a memory import in Claude's legacy memory experience, still used by a small number of Team and Enterprise organizations. The import flow displays the recommended export prompt, which asks your previous AI provider to list what it has stored about you, along with a text box for the results. Paste the exported text into that box, then click "Add to memory". Imports are experimental, so Claude may not always successfully incorporate the submitted memories.